**Worked example: reading the response from Create External Key**

Create External Key (`POST /v1/organizations/external_keys` on the Claude API) stores a config for a KMS key under your organization. Take a request that sends an AWS key's `type` and `kms_arn` plus a `user_profile_id`. The example response, with status 200, looks like this:

```json
{
  "id": "ekey_01SDCCSbTxrXDpWc1phhtcfK",
  "attachment": {
    "type": "attached"
  },
  "created_at": "2024-10-30T23:58:27.427722Z",
  "display_name": "prod-us-key",
  "geo": "us",
  "provider_config": {
    "kms_arn": "arn:aws:kms:us-east-1:111122223333:key/abcd1234-5678-90ab-cdef-000011112222",
    "type": "aws",
    "region": "us-east-1",
    "role_arn": "arn:aws:iam::111122223333:role/anthropic-cmek"
  },
  "type": "external_key",
  "updated_at": "2024-10-30T23:58:27.427722Z",
  "user_profile_id": "uprof_01SDCCSbTxrXDpWc1phhtcfK"
}
```

The top-level `type` marks the object as an `external_key`, and `id` carries the `ekey_` prefix. On Claude Platform on AWS, the `id` can instead be an AWS KMS key's ARN.

Inside `provider_config` are four fields, although the request supplied two. The `region` reads `us-east-1` because an omitted region is derived from `kms_arn`. The `role_arn` field also shows up, but it is deprecated and ignored, so leave it out of requests.

Note that `attachment` is an object with its own `type`, not a plain string. The value `"attached"` means a live or archived workspace uses the config to encrypt its data, while `"unattached"` marks an inert config that can be deleted. The `geo` field is the data residency geo, and `us` is the only supported value. Both timestamps are date-time strings. Finally, `user_profile_id` echoes the `uprof_` ID from the request and identifies the customer's user profile to which the key is bound.